**`unreadable` and `not_applicable` both sound like "no label" to me. Can I merge them in my Inference hooks rule?**

They describe different situations. In Inference hooks file frames (beta file checks, Claude Enterprise), `unreadable` means the file can hold a Microsoft Purview sensitivity label, but Anthropic couldn't read one. `not_applicable` means Anthropic doesn't read labels from that kind of file, such as an image or a text file, so labels tell you nothing about it.

Neither answer shows that the content is unlabeled, because a person can cause both. Encrypting a file can produce `unreadable`, and putting a labeled file inside a ZIP file can produce `not_applicable`. Your rule needs an explicit policy for `unreadable`, while `not_applicable` calls for a decision from the frame's other fields.